**Typing the inputs and outputs of Task tools**

Code that handles Task tool calls in the Claude Agent SDK for TypeScript can use ready-made types for what goes into each tool and what comes out. Release 0.2.141 exported `TaskCreateInput`, `TaskGetInput`, `TaskUpdateInput` and `TaskListInput`, together with `TaskCreateOutput`, `TaskGetOutput`, `TaskUpdateOutput` and `TaskListOutput`, and added them to the `ToolInputSchemas`/`ToolOutputSchemas` unions. The import path is `@anthropic-ai/claude-agent-sdk/sdk-tools`.

```ts
import type { TaskUpdateInput, TaskUpdateOutput } from '@anthropic-ai/claude-agent-sdk/sdk-tools';
```